**An exception to the 30-day retention path**

Turning on 30-day retention is the usual way for an unconfirmed Amazon Bedrock account to run Claude Opus 5.6, but one AWS environment offers the model exclusively with zero data retention. Customers there must be eligible for Enterprise Frontier Safeguards, without needing to set it up. Questions about whether a particular account can use the model go to the AWS account team. That environment is AWS GovCloud (US).